Download Skill Version Content, a beta endpoint of the Claude API, can be called with curl against `api.anthropic.com`. The command sets the `anthropic-version` header to `2026-10-21` and sends the API key as a Bearer token. `$SKILL_ID` and `$VERSION` select the skill and its version, and the response is a zip archive.

```bash
curl https://api.anthropic.com/v1/skills/$SKILL_ID/versions/$VERSION/content \
    -H 'anthropic-version: 2026-10-21' \
    -H "Authorization: Bearer $ANTHROPIC_API_KEY"
```